An engineer at a furniture retailer maintains the inventory lookup tools that store staff use through Claude in claude.ai. The tools sit on internal MCP servers reached through a Claude Enterprise MCP tunnel. He is sketching a layout with three clusters, each holding an independent signing authority for its server certificate, and wants to know whether the tunnel can hold all three.

It can't. A Claude Enterprise MCP tunnel holds at most two certificate authorities (CAs). Three separate CAs exceed that maximum, and even two would use up the room that a CA replacement needs. The recommended design is to share his own CA between the clusters, which on Helm is kept in the `tunnel-ca` Secret. He also sets `gateway.replicaCount`, which is 2 by default, so that all installs total at most three tunnel clients, one for each pod.